A solo developer has finished a mobile puzzle game and wants to sell hint packs from her own website, but she has never set up game payments and cannot tell where one task ends and the next begins. The Xsolla AI Toolkit, a plugin listed in the Claude marketplace on claude.com, addresses that spread of work. It is an Xsolla agent skills toolkit offering guided, end-to-end workflows in seven areas: merchant setup, catalog design, Login/NewID, Pay Station, webhooks, storefront build and shop branding. According to its listing, the toolkit works by calling Xsolla REST APIs directly. The developer can get it from the listing's "Add to Claude" link, and its workflows span her account, her items, player sign-in, payment and the look of her shop.